Claude Cowork can prepare two documents at the end of an engineering sprint. The first is a sprint retro, which covers what shipped, what slipped and which themes the team should discuss. The second is a separate on-call handoff, which tells the next rotation what it needs to know. Claude builds both from the sprint cycle that just closed and from the team's chat channels. Claude Academy lists this workflow, titled "Write the sprint retro and on-call handoff," as a 10-minute engineering use case.